**Q: Someone told me that at Zapier you can get code written just by putting an emoji on a Slack thread. Is that real?**

It is, according to Anthropic's Claude Enterprise case study. Zapier's CTO built a system in which adding an emoji to a Slack thread triggers Claude to analyze the context, generate code and create a merge request, which is a proposed code change submitted for the team to review. The whole sequence happens within minutes.

That system is one part of a wider pattern at Zapier. The company's engineering teams rapidly adopted Claude Code, Anthropic's coding tool, for everything from code generation to automated merge requests.